A product manager named Aiko is planning a voice-based training app. Her engineers want the fastest model available, and she has to decide whether response time should outrank everything else.

Yoodli, which runs real-time AI sales roleplays on Claude, faced the same ranking question. Anthropic's case study grants that latency, the delay before a reply arrives, matters for a product built around real-time conversation. CTO Derek Sessions and his team nonetheless found that conversational intelligence mattered even more. The reason lies with the users. Experienced professionals stop taking the exercise seriously when the AI persona, the character they practice against, fails in any of three ways: it drifts out of character, it gives unrealistic objections, or it responds with generic answers. Aiko can check candidate models for those three failures as well as for speed.